**Is `RUNBOOK.md` mandatory for the Zoom plugin's Contact Center Web skill? I assumed it was the file the skill starts from.**

No on both counts. In the partner-built Zoom plugin in Anthropic's knowledge-work-plugins repository, the skill's entrypoint is `SKILL.md`. The Contact Center Web 5-Minute Preflight Runbook, which is the `RUNBOOK.md` file under `skills/contact-center/web/`, says of itself: "This runbook is an operational convention (recommended), not a required skill file." It is a checklist that the plugin recommends running through before deep debugging of a Zoom Contact Center web integration.